**The `review-reputation` skill**

`review-reputation` is one of the skills in the Claude Small Business plugin (Pro, Max, Ultra, Team and Enterprise plans). It gathers reviews and customer feedback into themes, drafts review replies, and spots customers who've gone quiet. Its default tools are Gmail, HubSpot, Monday.com, PayPal, Shopify, Square, Stripe, Zoho CRM and Zoho Desk. Replies remain drafts until the user approves them.